Monetary values in the Claude Enterprise Spend Limits API, such as `amount` and `period_to_date_spend`, are strings expressed in minor units of the organization's billing currency. For an organization billed in USD, the minor unit is the cent, so `"50000"` represents $500.00 USD. To show dollars, parse the string as a decimal and divide by 100. Binary floating-point should be avoided for large values. The rule covers every monetary value that the API uses.